**I've got the Google Cloud URL for streaming my Managed Agents session events, but I'm stuck on credentials. What goes in the auth header there?**

A Google Cloud access token. Anthropic's example for the beta Stream Events endpoint on Google Cloud (Anthropic managed) gets one from the `gcloud` command line and sends it as a bearer token:

```bash
curl https://claude.googleapis.com/v1/projects/$ANTHROPIC_GOOGLE_CLOUD_PROJECT/locations/global/workspaces/$ANTHROPIC_GOOGLE_CLOUD_WORKSPACE_ID/invoke/v1/sessions/$SESSION_ID/events/stream \
    -H 'anthropic-version: 2026-10-21' \
    -H 'anthropic-beta: managed-agents-2026-04-01' \
    -H "Authorization: Bearer $(gcloud auth application-default print-access-token)"
```

The shell runs `gcloud auth application-default print-access-token` and places its output after `Bearer`. The header has the same name as in the Claude API example, but the value differs: there it holds `$ANTHROPIC_API_KEY`, while on Google Cloud it holds the token that `gcloud` prints.